Tickets in a repair queue for scientific scripts are closing as "done" with nothing repaired. The worker treats any successful Messages API response as the final answer.

When Claude calls the text editor tool, the response has `stop_reason` set to `"tool_use"`, and the application has a command to run. The `content` array can open with a short `text` block, followed by a `tool_use` block holding `id`, `name` and `input`. A response from `claude-opus-5-6` looks like this in part:

```json
{
  "stop_reason": "tool_use",
  "role": "assistant",
  "content": [
    {"type": "text", "text": "First, let me take a look at the file to identify the issue."},
    {
      "type": "tool_use",
      "id": "toolu_01AbCdEfGhIjKlMnOpQrStU",
      "name": "str_replace_based_edit_tool",
      "input": {"command": "view", "path": "primes.py"}
    }
  ]
}
```

The worker should keep such tickets open, run the command and return a `tool_result`.